Usage and Cost Analytics is the Claude Platform API for querying an organization's usage and its costs, with endpoints for each. Calls to these endpoints use a beta header and take dimensions and filters. A query must stay within limits on its date range and on its time buckets, the intervals into which data is grouped. The header, the limits and a statement of how fresh the data is can be found at `https://platform.claude.com/docs/en/manage-claude/usage-cost-analytics-api.md`.